**Q: So I've been using my Claude skill for a while, and today it stumbled on a weird case. We sorted it out in the chat, but how do I get that fix into the skill itself?**

Take the example back to skill-creator, the skill that helps build and refine other skills. Anthropic's Complete Guide to Building Skills for Claude recommends this as iterative improvement: after you use a skill and run into edge cases or failures, bring those examples to skill-creator. The guide gives a sample prompt that draws on the conversation where the problem and its fix came up, with a placeholder for the edge case:

```
Use the issues & solution identified in this chat to improve how the skill handles [specific edge case]
```